`/workflows` is the Claude Code command for monitoring dynamic workflows. A dynamic workflow is a script that runs many subagents and cross-checks their results. The command lists both running and completed runs, shows the phase each run is in, and reports how many agents have finished.

```
/workflows
```